**RTMS for Zoom Video SDK**

Zoom Video SDK delivers RTMS streams to a Video SDK App. The start event is `session.rtms_started`, the stop event is `session.rtms_stopped`, and the payload ID is `session_id`. The partner-built Zoom plugin in anthropics/knowledge-work-plugins shows the stop payload in its RTMS webhooks reference:

```json
{
  "event": "session.rtms_stopped",
  "payload": {
    "account_id": "account_id",
    "object": {
      "session_id": "session_id",
      "rtms_stream_id": "stream_id"
    }
  }
}
```